An owner using Anthropic's Small Business plugin chooses a document format a single time and does not pick one for every proposal or hiring packet. That choice is made while the `smb-onboard` skill runs and is then saved to the Cowork session memory directory. It goes into the `## Business context` block, whose format is specified by `skills/smb-onboard/reference/onboard-checklist.md`. Within that block, the line holding the choice is named `Output preference`.